**Q: All my handlers for Claude's browser use tool return strings. Do I do the same for screenshots, maybe with the base64 pasted in as text?**

A screenshot goes back as an image block. In the browser use toolset (`browser_toolset_20260801`), the `content` of a `tool_result` can be a string or a list of content blocks. Text suits member tools such as `navigate`, `read_page`, `left_click` and `type`, while `screenshot` returns a list holding an image of the viewport. In Python:

```python
def screenshot_content(png_base64):
    return [
        {
            "type": "image",
            "source": {
                "type": "base64",
                "media_type": "image/png",
                "data": png_base64,
            },
        }
    ]
```

Here `png_base64` is the viewport capture from your browser automation, encoded as base64. Assign the returned list to the result's `content`, the same field your string results use.